Interactive use of the Sentry plugin in Claude Code is not affected by the vault limitation, since that OAuth session is held by Claude Code itself. Scheduled work is a different case for organizations that refuse user-bound OAuth tokens. `Bearer` is the only scheme a Managed Agents vault can send, and until `static_bearer` credentials gain an authorization-scheme option from the platform, those organizations cannot be served by the Sentry triage Managed Agents quickstart.